Status 400 from the Claude API on a structured outputs request can mean that the API rejected the JSON schema. To resolve it, remove the unsupported features from the schema, along with any nonstandard keyword that the error message names. Hand editing isn't always needed for constraints, because most SDK helpers can transform a schema that uses unsupported ones. Not every helper does so.